A front-end engineer helping a friend with an agent project asks two things about its summary page: where the styles are kept, and whether the page gets rebuilt from scratch whenever a setting changes. The project was made with the `launch-your-agent` skill for Claude Code, and the CLAUDE.md of anthropics/launch-your-agent answers both. The styling lives in a sibling file named `overview.css`. The HTML links to it and never inlines it, and the skill copies that file once into `my-agent/`, the folder generated for the agent. The overview HTML itself is written once. From then on it is edited in place, and the edits cover any slot whose field in the build sheet has changed. So the engineer should look in `overview.css` for appearance and expect targeted edits to the existing HTML file.